**Skills from a mounted GitHub repository**

Loading skills from GitHub is a Claude Managed Agents capability added on August 7, 2026. It works through repository mounting: once a session mounts a repository, the skills in that repository's root `.claude/skills` directory are discovered automatically. Discovery happens at session start, and the skills found are available to the agent for that session.